**Q: I came across something called Meerko on the Claude marketplace. What does it do, and will it start emailing people without me?**

Meerko is a plugin listed on the Claude marketplace at claude.com/marketplace/plugins/meerko. Its listing calls it "the open-source outbound engine", and it handles outreach to other businesses. According to the listing, Meerko finds B2B (business-to-business) leads, verifies their work emails, sends email sequences from your own Gmail or Outlook, and then sorts and answers the replies that come back.

On the second question, the listing says that by default every email waits for your approval. Under that default setting, you sign off on a message before Meerko sends it.